`x-ratelimit-requests` carries the request limit on calls that an official OpenAI SDK makes to the Claude API through Anthropic's compatibility layer. It replaces OpenAI's `x-ratelimit-limit-requests`, which the layer does not return. The two companion headers for request counts keep their OpenAI names: `x-ratelimit-remaining-requests` and `x-ratelimit-reset-requests` are both fully supported. The limits themselves follow Anthropic's standard rate limits for the `/v1/messages` endpoint. The layer is meant chiefly for testing and comparing model capabilities.